`web_search_requests` is a counter nested under `server_tool_use` in the `usage` object of the `message_delta` event in a Claude Messages API stream. It gives the number of web searches made for that response. Anthropic's example with Claude Opus 5.6 reported 1:

```json
"usage":{"input_tokens":10682,"cache_creation_input_tokens":0,"cache_read_input_tokens":0,"output_tokens":510,"server_tool_use":{"web_search_requests":1}}
```

The `usage` object in that stream's `message_start` event had no `server_tool_use` field at all.